**`stream_events` plus `events.list`: reconnecting to a Claude Managed Agents session in Ruby**

`stream_events(session.id)` and `events.list(session.id)` work together when a Ruby client rejoins a Managed Agents (beta) session mid-run. The stream is opened first so that it buffers. The list call, paged with `auto_paging_each`, then fills a `Set` with past event ids. Finally the loop tails live events, skipping known ids and recording new ones.

```ruby
require "set"

stream = client.beta.sessions.events.stream_events(session.id)

seen_event_ids = Set.new
client.beta.sessions.events.list(session.id).auto_paging_each { |past| seen_event_ids << past.id }

stream.each do |event|
  next if seen_event_ids.include?(event.id)
  seen_event_ids << event.id
  # handle the event
end
```